Some Model Context Protocol (MCP) features need the server to contact the client first, and these are difficult over plain HTTP. The reason is addressing: a client knows the server's URL and can send a POST to it and receive an answer, but the server does not know the client's address. Server-initiated requests, and the client's replies to them, therefore lack an easy path. The constraint belongs to HTTP in general rather than to MCP, and it underlies the limitations of MCP's streamable HTTP transport.